A developer who wants detailed documentation on a particular Claude model, whether an early one such as Claude 2 or a later one such as Claude Opus 5.6 or Claude Sonnet 5.6, can find the links gathered in one place. Anthropic calls these documents system cards or model cards, and the Claude Platform documentation lists them at https://platform.claude.com/docs/en/resources/overview, on the page titled Model cards.